The **Compliance API** toggle used during setup also turns Anthropic's Compliance API off, with four distinct effects:

- Activity Feed events: new activity isn't recorded, and earlier events are kept.
- Access Transparency events (enrolled organizations): recorded, but unreadable.
- Local session transcripts (Claude Enterprise organizations): content isn't captured.
- Plugins, connectors, and connector requests: keys can't read them through the Admin API with `read:compliance_org_data`.

Activity and transcripts missed while it is off can't be recovered. A Claude Console organization with Enterprise Frontier Safeguards can't turn the Compliance API off itself.